**Q: We'd connect five tools to enterprise-search. I believe the wait should be about as long as the slowest one, not all five added up. Have I got that right?**

You have. The search-strategy skill in the enterprise-search plugin, from the GitHub repository anthropics/knowledge-work-plugins, tells Claude: "Always execute searches across sources in parallel, never sequentially." Sources are the connected tools, such as chat, email, cloud storage, a wiki and a project tracker. The skill states the expected effect on timing: total search time should be roughly equal to that of the slowest single source, not the sum of all sources. With five tools connected, the slowest of the five therefore sets the approximate search time.